**Is Claude for Education just a student version of the Pro plan?**

*My university gave me a Claude for Education login. I assumed it's basically Claude Pro with a campus label on it. Is that right?*

No, the two sit in different product categories. Claude for Education is one of Anthropic's commercial products, in the same group as Claude for Work and the Anthropic API. Claude Free, Pro and Max are consumer products. The account you received is associated with your university's Claude for Education partnership with Anthropic. When you look for information on who controls your account and its data, use what applies to Claude for Education specifically, since material about Free, Pro or Max describes the consumer side.